Aisha joined a networking team last week and is reading unfamiliar C code. One function behaves oddly, and a struct she needs to change seems to be used all over the project. She would like to put both questions to Claude in ordinary words.

The Clangd LSP plugin for Claude Code is described as supporting this kind of request. Its listing says that Claude will have access to enhanced code understanding once the plugin brings in clangd, the official LLVM/Clang language server. The listing's two example questions match Aisha's needs: "What's wrong with this function?" and "Find all references to this struct."

To get there, she installs Clangd LSP, makes sure clangd is installed on her system, and opens the C files, at which point the language server activates automatically.